# Runbook: managing members of a shared Claude project

This runbook applies to Claude Team and Enterprise plans, where a project can be shared with other users in the same organization.

## When someone joins
1. Open the project and click the "Share project" button, which sits to the right of the project name.
2. Type the person's name or email address. For a group, paste in a list of email addresses.
3. Assign each person a permission level.
4. Click "Share," which sends the invitations.

## Choosing the level
- **Can view** lets the member see the project's contents, knowledge and instructions and chat within it. Editing is not allowed.
- **Can edit** lets the member change project instructions and knowledge, update member settings and actively contribute. On Enterprise plans it also covers adding project tags, which are in beta.

## When you review access
Open the sharing menu. It lists every current member alongside that member's permission level. Pay most attention to "Can edit" entries, since those members can alter the instructions and knowledge that all chats in the project use.

## When a role changes
In the sharing menu, select a new role for the member. A teammate who has finished maintaining the project's documents but still chats in it can move from "Can edit" to "Can view."

## When someone should lose access
The project creator clicks the member's current role in the sharing menu and selects "Remove access." If you did not create the project, pass the request to the person who did.